**When two Claude Enterprise roles disagree about a connector tool**

Suppose a member set to "Custom" belongs to two groups, and one group's custom role marks a Jira tool "Blocked" while the other's marks it "Always allow." The role-level result is "Always allow," because the looser grant wins tool by tool. Blocking a tool in a single role therefore doesn't take it away from someone whose second role grants it, although the organization-wide tool policy can still limit it. Claude Enterprise describes this by calling connector permissions additive across roles, matching how capabilities behave.